Maven Bio, a plugin in the Claude marketplace, gives Claude real-time structured life sciences data, according to its listing. The data covers eight kinds of records: drug products, companies, clinical trials, indications, deals, financings, mechanisms and targets. The listing states that these records are linked to each other and also linked to the source documents behind them.